Minutes to hours is the half-life class for a bare protein binder smaller than 30–50 kDa, because renal filtration by the kidneys clears it. With albumin binding the class becomes days, and with an Fc it becomes days to weeks. These three format-based ranges are stated in `developability-checks.md`, a reference file that Claude uses in the Binder Gauntlet skill for de novo miniprotein binder design, published in the anthropics/life-sciences GitHub repository.